**MAIA: Researching Places as Maps and Tables**

MAIA is a geospatial research engine listed in the Claude marketplace on claude.com. It handles questions about places in the United States, in any field, and its listing summarizes the purpose this way: "get answers from the physical world, built as map and table datasets."

Work with MAIA begins with a question asked in plain language. MAIA's agent researches that question and builds the answer as a project, which contains a map and a table. Each answer links to the full map and table in MAIA.

According to the listing, MAIA can answer several kinds of question. It can identify which places or properties match a user's criteria, who owns them and what is near them. It can also report how many of them there are in an area. When a list is wanted, MAIA can produce one with contacts or other details that it researches for each row.

The data in these answers can include parcels, owners, zoning, buildings and contacts. It can also cover businesses and points of interest, schools, roads and land use. Beyond those categories, MAIA's agent can find suitable public map layers and add them.